**Claude Pro and Max subscriptions and account deletion**

A Claude Pro or Max subscription prevents immediate deletion of the account it belongs to. The order of steps is fixed. First, the user cancels the subscription from the Billing settings. Second, the user waits until the current subscription period ends. Third, once the subscription has lapsed, the user goes ahead with deleting the account. Cancelling alone is not enough to proceed, because the remaining subscription period has to run out as well.